**Seedance's Default Music and Captions in QuickDesign UGC Videos**

QuickDesign is a command-line tool and Claude Code skill for generating AI images and videos. Its README lists Seedance 2.0, including reference-to-video (R2V), among the video models it drives. One of the skill's reference files, `no-music-no-subtitles.md` in the anthropics/claude-plugins-community repository, deals with two Seedance R2V habits that work against UGC, meaning video in the style of user-generated content.

The first habit affects sound: Seedance R2V layers a music track under the voiceover. The second affects the picture: when a prompt contains quoted speech, the model burns hallucinated subtitles into the pixels. The skill's authors call these off-target defaults and say that both kill the authentic creator vibe.

Their remedy is two short sentences added to the prompt, one covering audio scope and one covering visual scope:

```
No music score. No subtitles or on-screen text.
```

The skill's default has two conditions that must hold together. A Seedance R2V prompt receives the lines when it uses the `--generate-audio` flag and also contains quoted speech. What it receives is the short form shown above, not a longer version.

Brevity is deliberate. A prompt writer who removes the music may be tempted to name the background sounds that should stay, such as street noise, café chatter, dish clatter, an espresso machine or footsteps. The skill advises against that. According to its authors, Seedance produces natural ambient sound on its own, and an enumerated list leads the model to treat the items as a script, so the audio comes out feeling staged. The file's instruction on this point is "Trust the model."